**Qualified ZDR eligibility for raw-schema structured outputs**

"Qualified" is the zero data retention (ZDR) eligibility level of Claude's structured outputs when used with a raw JSON schema. Prompts and Claude's outputs aren't stored. The JSON schema is the one item that is cached, for up to 24 hours since its last use. Restrictions apply to Covered Models. Strict tool use, enabled by `strict: true` on tools, falls under the same terms because it runs on the same grammar pipeline.